**The outcome grader has no web tools**

The grader in outcome-driven sessions of Claude Managed Agents (beta) runs without `web_search` and `web_fetch`. Web tool settings on the agent toolset do not alter this. Whether `allowed_domains` permits certain hosts, `blocked_domains` excludes some, or neither list is set, the grader still has neither of the two web tools.